For every member of an agent team to get the same message about speed, two things have to reach all of them. One is a common count of elapsed seconds, written like `[elapsed 252s]`. The other is a request to avoid waste: "Time matters here: do not spend time that can be avoided, and the earlier a correct result is obtained, the better." That line goes below the task in the first `user` message, separated by a blank line, and is repeated as the ending of every helper's brief. Together they form Anthropic's technique for showing elapsed time to agents on the Claude API.